**How Claude reasons about realistic test values**

Realistic test data depends on knowing what a prompt template is for and where each placeholder's value would come from. In the Claude Cookbook notebook "Generate synthetic test data for your prompt template" (Python SDK), `claude-sonnet-5-5` writes this out in order. It opens with a summary of the template and its creator's goal, such as accurate, policy-grounded support answers. Next it covers each variable's production supplier and a plausible value: a company or developer provides policy documents, while a customer types a casual question. This text sits inside the response's `<planning>` block.